**`stop_details` on Claude Messages API responses: always populated?**

Normally not. `stop_details` is the object that describes why a request was refused, and it's filled in when `stop_reason` is `"refusal"`. Under any other stop reason, such as `"tool_use"`, it is `null`.

Resumable Messages changes that. Once that feature is on, each response carries a `stop_details` object, and the object's `type` field holds the same value as `stop_reason`. A check like "`stop_details` isn't null, so this was refused" would therefore misfire with Resumable Messages enabled. Testing `stop_reason` against `"refusal"` works in both setups.